**Limits of a Test connection verdict**

**Test connection** for Claude Enterprise Inference hooks sends a synthetic prompt and includes no file frame, the type of request used for the beta checks on uploaded files. Getting a verdict back demonstrates one thing: the AI security server answered. The result gives no evidence that the server inspects file frames, and it gives none that the server accepts large request bodies.